# Troubleshooting Ask Claude in the Claude for Government admin portal

Ask Claude is the admin portal panel where administrators question Claude about Claude for Government and their deployment. These entries cover behavior that can look like a fault.

**There is no Ask Claude button.**
Check the top of the organization admin view or the tenant view, which are the places where **Ask Claude** appears. If it isn't there, contact your Anthropic representative. The same contact handles a request to turn Ask Claude off for your agency.

**Claude can't report usage or credits.**
Look at the **Organization Analytics connector** setting. When it is off and also locked at the tenant level, usage and credit reports aren't passed to Claude. It can still tell that a limit has been reached. Switching the setting off without locking it doesn't have this effect, and Claude keeps its access to the reports.

**Claude knows a setting holds "2 hosts" but can't name them.**
This is expected. For a list or free text typed into a setting, Claude receives the amount that is saved and not the content.

**Claude can't repeat a key or token.**
Tokens, keys, and any values that the portal masks are never given to Claude, so rewording the question won't produce them.

**The conversation disappeared.**
The exchange lives in your browser tab. Reloading the page ends it, and so does clicking **Start over**.